# Checklist: writing a `session.receive` hook in a Claude Code mod

A mod's `session.receive` hook runs when a message arrives for the session, before Claude reads it. Work through these checks before relying on one.

- **Does every path return something deliberate?** Return `next(e)` to pass the message on unchanged, or `{ consumed: reason }` to keep it from Claude.
- **Does the hook read the right fields?** `e.text` holds the message. `e.origin.kind` has values such as `peer` or `peer-send-message` for another session or agent, `task-notification`, or `scheduled-trigger`.
- **Does any branch depend on the sender's name?** Remove it. The sender wrote that name and could have written anything.
- **Does the mod assume it sees every message?** It doesn't. The event never fires for a message that the session's inbound controls refuse on arrival.
- **Does the mod assume the user has approved what it reads?** A message held for approval reaches the hook first, so the text may still be unapproved.
- **Does code after `next(e)` assume delivery?** `next(e)` rejects when the message isn't delivered.
- **Does a reply use the right address?** To answer the sender, call `$.session.send({ to, text })` with `to` set to the string address the message came from. The object forms are `{ sessionId }` for another of the user's sessions and `{ agentId }`, from `$.agent.list()`, for a subagent or agent team teammate.

This JavaScript hook shows task notifications in a toast and keeps them from Claude, while every other message passes through:

```javascript
on('session.receive', async ($, e, next) => {
  if (e.origin.kind === 'task-notification') {
    $.ui.toast(e.text)
    return { consumed: 'shown as a toast' }
  }
  return next(e)
})
```